**Q: I wrote fake `curl` and `bash` scripts to test `download_cli.py` in claude-agent-sdk-python and had them echo to stderr, but I see nothing. Are they even being called?**

They may well be. `run_command()` captures the child process's output, so whatever a stub prints to stderr is swallowed. The repo's `verify` skill has the stubs append to a file named by `$MARKER`. Its stub `curl` logs its arguments, writes `CURL_BODY` (or a default script) to the `-o` path, and exits with `CURL_EXIT`, defaulting to 0:

```bash
#!/bin/bash
out=""; prev=""; for a in "$@"; do [ "$prev" = "-o" ] && out="$a"; prev="$a"; done
echo "[stub curl] argv: $*" >> "$MARKER"
[ -n "$out" ] && printf '%b' "${CURL_BODY:-#!/bin/bash\necho hi\n}" > "$out"
exit ${CURL_EXIT:-0}
```

The stub `bash` does nothing except log its arguments:

```bash
#!/bin/bash
{ echo "[stub bash] argc=$#"; for a in "$@"; do echo "    <$a>"; done; } >> "$MARKER"
```